**Q: How do I create a PagerDuty escalation policy over the API?**

Send `POST /escalation_policies`. The pagerduty-api skill in Anthropic's claude-tag-plugins repository gives a body of this shape:

```json
{"escalation_policy":{
  "type":"escalation_policy",
  "name":"<name>",
  "num_loops":2,
  "escalation_rules":[{
    "escalation_delay_in_minutes":10,
    "targets":[{"id":"<schedule id>","type":"schedule_reference"}]
  }]
}}
```

Each target is either a schedule (`schedule_reference`) or a user (`user_reference`). To see which policies already exist, call `GET /escalation_policies`, which accepts `query`, `user_ids[]`, `team_ids[]`, `sort_by` and `include[]` with the values `services`, `teams` or `targets`. A single policy is read, updated or removed with `GET`, `PUT` or `DELETE` on `/escalation_policies/{id}`.